`BetaRunnableTool` joins a schema to executable code in the Anthropic C# SDK. Its `Definition` holds the tool's JSON schema, and its `Run` delegate executes when Claude calls the tool through the beta tool runner, the helper that automates the tool-use loop.

```csharp
var getWeatherTool = new BetaRunnableTool
{
    Name = "get_weather",
    Definition = new BetaTool
    {
        Name = "get_weather",
        Description = "Get the current weather in a given location.",
        InputSchema = new InputSchema
        {
            Properties = new Dictionary<string, JsonElement>
            {
                ["location"] = JsonSerializer.SerializeToElement(new { type = "string" }),
            },
            Required = ["location"],
        },
    },
    Run = (toolUse, _) =>
    {
        var location = toolUse.Input["location"].GetString();
        return Task.FromResult<BetaToolResultBlockParamContent>(
            $"Weather in {location}: 20°C, sunny"
        );
    },
};
```